**`git remote set-head origin --auto`**

`git remote set-head origin --auto` asks the remote which branch is its default and creates `origin/HEAD`, the ref that Claude Code's `/security-review` diffs against. Fetch first:

```bash
git fetch origin
git remote set-head origin --auto
```

It fails with `error: Cannot determine remote HEAD` when the remote advertises no default branch, because it is empty or its HEAD points at an unpushed branch; name the branch explicitly instead. It fails with `error: Not a valid ref` when your clone doesn't fetch that branch; widen the refspec first.